**Q: My understanding is that the sprint-planning skill in Anthropic's product-management plugin is only for day one of a brand-new sprint. Is that right?**

No, kicking off a new sprint is just one of four situations that the skill's description names. The description of sprint-planning, in the anthropics/knowledge-work-plugins repository, also says to use it when sizing a backlog against team availability, accounting for PTO (paid time off) and meetings. A third case is deciding what is P0 versus stretch, where P0 means work that must ship and stretch means work to cut if things run long. The fourth is handling carryover, the unfinished work left from the last sprint.